**Q: We granted create, read, list, update and delete on webhooks, so all five verbs. Why does regenerating the signing secret still get refused on Claude Platform on AWS?**

Those five actions don't reach that route. Claude Platform on AWS controls access through AWS IAM, and `POST /v1/webhooks/{id}/regenerate_signing_secret` maps to a sixth action, `RotateWebhookSecret`. A principal holding `CreateWebhook`, `GetWebhook`, `ListWebhooks`, `UpdateWebhook` and `DeleteWebhook` can manage the webhook itself and still can't replace its secret.

Add the action to your policy with the service prefix:

```text
aws-external-anthropic:RotateWebhookSecret
```

When you look for the rotation in AWS CloudTrail afterwards, search Management events. That is the event type recorded for this route.